Planning in shared projects, scaling with cloud agents and shipping securely to production are the three activities that one Claude Marketplace listing uses to summarize its product. The stated purpose is for human teams and agents to build software together. The product is Grok Build, which the marketplace presents as an AI coding platform and marks as "Powered by Claude".